# Features, marks and refusals in Enterprise Frontier Safeguards

Three ideas explain many of the refusals that a platform meets when it offers Enterprise Frontier Safeguards (EFS) to its customers on Claude Platform. A *user profile* stands for a customer. A *mark* is the platform's record that the customer is eligible. A *feature*, such as `storage` or `human_review_exemption`, is something that the customer's approval covers, and it can read `active` or `inactive`.

In a workspace with EFS on, Anthropic can answer a request with a 400 approval error, for example `storage_not_approved`. Two causes lie in the request: it carries no approved user profile ID, or it is the platform's own request, which shouldn't go through that workspace at all. The other two involve `storage` and `human_review_exemption`. When either one is still `inactive` after a few minutes, the platform works through the fix for an inactive feature. When both have turned `active` and refusals go on a few minutes later, the question belongs with the Anthropic account team.

The fix for an inactive feature begins with the history of the mark. If the platform marked the customer at a time when it had only the zero data retention (ZDR) terms, that mark leaves `storage` at `inactive`, and the customer's status may remain `pending`. Such a customer has to be moved to EFS through an ordered procedure in which the mark is removed and made again, and the account team confirms first because the later steps end the customer's ZDR.

An inactive feature with any other cause goes to the account team. Platforms that have no account team reach the Anthropic sales team at https://claude.com/contact-sales.